**One settings table for a subtitle editor**

A subtitle-translation tool keeps a single conversation per feature film and condenses earlier scenes while translators keep working. Some studios run it through Google Cloud and others through Microsoft Foundry hosted on Anthropic. The developer has started two separate tables of allowed models.

One table is enough. For background compaction, the beta Messages API feature (header `compact-2026-09-04`) that builds a summary while the conversation proceeds on its full history, Claude Models on Google Cloud (Google managed) and Microsoft Foundry (hosted on Anthropic) have identical lists: Claude Fable 5.2, 5.1 and 5; Mythos 5.2, 5.1 and 5; Opus 5.6, 5.5, 5, 4.8, 4.7 and 4.6; Sonnet 5.6, 5.5, 5 and 4.6; and Haiku 5.5. That is the Claude API's list minus Claude Mythos Preview. Microsoft Foundry (hosted on Azure) has a different, shorter list and needs its own table.